The founder of a two-person startup plans to let one agent click through her web app for testing and another change the app's code. With little spare time, she wants to know whether a mistake matters equally in both cases.

It does not. Computer Use, in which Claude operates an interface through actions such as "left_click" and "type" and gets a screenshot back from each call, has very low error costs. Claude Code, which reads files, updates them and runs tests, has error costs that are low but not negligible.

Both agents tackle complex problems where mistakes are manageable, so both suit her plan. Coding errors can be caught and fixed without catastrophic consequences. Still, because the cost of a Claude Code error is not negligible, her limited checking time is more usefully spent on the code changes than on the click-through sessions.